**Timeline of a planned signing key change**

A self-hosted Claude Managed Agents server signs agent identity tokens (short-lived JWTs that name an agent) with a private key, and receivers verify them against the published public keys. Replacing that key on purpose happens in phases, each with a condition for moving on.

*Phase 1: list the receivers.* MCP servers and gateways that check the tokens are on the list. A deployment that uses workload authorization grants has more entries: every authorization server counts as a receiver, and so does the client registration for each `client_id` setting. The same enlarged list applies in a leak.

*Phase 2: publish both keys.* Add the new key to the published set while the old one stays in it. Send the set to the administrator of every authorization server, as with each key set that you publish.

*Phase 3: wait.* Servers keep signing with the old key until every receiver on the list has the new one.

*Phase 4: switch.* Servers begin signing with the new key. Tokens signed with the old key may still be unexpired, so the old key remains published; `published_key_files` is the setting to look at.

*Phase 5: retire.* The old key can leave the set after its tokens have expired.

*Later, if an upgrade is rolled back.* The old release boots from its own values files or Compose directory. When those contain or name an earlier key, put the key in use and its files there before the rollback. In that situation, also bring `published_key_files` in line with the settings in use, because an outdated list can restore a leaked key to the key set.